Asking for work in smaller pieces is the fix when replies in a self-hosted Claude Managed Agents session run out of room in the middle of a tool call. You can recognize this case from the error that ends the turn. It is a `tool_use_limit_reached_error`, and the first words of its message are `This turn stopped because 5 model responses`.